**`mcpdo auth/list` and `mcpdo auth/clear`**

`auth/list` shows the credentials stored for `mcpdo`, the experimental MCP Inspector connection client. Each is annotated with the catalog or connection names it is "known as", and with `● live` when an open connection holds it. `auth/clear <url-or-name>` removes one stored credential, identified by store URL or friendly name. Passing `--all --yes` clears every one.

```bash
mcpdo auth/list
mcpdo auth/clear my-server
mcpdo auth/clear --all --yes
```